A mobile game studio keeps its encryption keys in Google Cloud and wants one to protect its Claude workspace for dialogue writing. The developer's key check in the Claude Console ends in **Connection failed**.

Verification of customer-managed encryption keys (CMEK) on Google Cloud KMS has three known causes of failure. The key needs the organization label, holding the Anthropic organization ID in lowercase. The domain restricted sharing organization policy blocks the grant to Anthropic's service account, and the fix is to add an exception. The key's primary version must also be enabled, since a disabled or destroyed version fails.

This command lets him check the grant:

```bash
gcloud kms keys get-iam-policy <your-key-name> \
  --project=<your-project-id> \
  --location=<region> \
  --keyring=<your-keyring-name>
```

If the grant to Anthropic's service account is absent, domain restricted sharing is the listed cause to investigate.